A messaging bridge between Telegram and Claude Code is available in the Claude plugin marketplace. It serves as a Telegram channel for Claude Code and comes with its own built-in access control. The marketplace lists it under the name Telegram, as a plugin for Claude Code.